An escape-room operator has an agent draft new puzzle clue cards. The script that fetches the cards lists files and grabs an entry, and today it came back with a floor plan uploaded for a different room.

The list call was missing its filter. With Claude Managed Agents, `client.beta.files.list` without `scope_id` returns all files uploaded to the account, so old inputs like that floor plan are exactly what it contains. It is not a view of one session's work.

Adding `scope_id` limits the results to files that the given session wrote to `/mnt/session/outputs/`:

```ts
const clueCards = await client.beta.files.list({
  scope_id: session.id,
  betas: ["managed-agents-2026-04-01"],
});
```

Over raw HTTP, this TypeScript call corresponds to `GET /v1/files?scope_id=...`. The unfiltered form suits an account-wide look at uploads; finding the clue cards from today's session needs the scoped one.